A run-trigger line is the part of a Claude Managed Agents (beta) `system` prompt that tells an agent with dynamic workflows enabled when to start a run. A good one names two sets of tasks from the agent's domain: large ones that call for a run, like scanning a whole repository or checking many sources, and small ones the agent handles itself. A contract-review agent uses:

```text
You review contracts. When you're asked to review more than a few contracts, start a workflow run that reads them in parallel and combines the findings. Review one or two contracts yourself, without a run.
```